Removing a Claude Code plugin that was installed at project scope requires naming that scope, because removal acts on a single scope and targets `user` unless told otherwise. The three choices for `-s, --scope` are `user`, `project` and `local`. For a plugin called `formatter` from `my-marketplace`, success is reported as `Successfully uninstalled plugin: formatter (scope: project)`, without `Successfully` in a terminal, after running:

```bash
claude plugin uninstall formatter@my-marketplace --scope project
```

The subcommand is `claude plugin uninstall`, also reachable as `remove` or `rm`.